# Worked example: two Claude Code errors on one Windows machine

Dana uses the Claude Code VS Code extension on Windows with the native build, and PowerShell is her integrated terminal's shell.

**First error: `Could not locate the Claude CLI on PATH`.** She opens a new PowerShell window outside VS Code and runs `where.exe claude`. An empty result would have meant adding the CLI's install directory to PATH, but a path prints. That leaves two explanations: the entry comes from her PowerShell profile, or VS Code hasn't yet seen a PATH change. She finds the edit in her profile, which the extension doesn't run, and sets the entry as a user environment variable instead. A system variable would also work. She then restarts VS Code, because the extension relies on the PATH captured at VS Code's startup.

**Second error: `Claude Code process exited with code 4294967295`.** It shows up right after a turn completes. Dana is on a version earlier than v2.1.273, where the extension reported this exit at every turn boundary even though nothing was lost. From v2.1.273, the extension closes the session quietly when the exit lands at a turn boundary with no waiting message and no running background task, and the next message resumes the conversation.

For a different exit, such as code 1, she would click the logs link beside the error (**Show logs**, or **View output logs** before extension v2.1.334), run `claude` in a terminal in the same project, where the failure usually reproduces with its real message, and check her installation and configuration with `claude doctor`. In an Agent SDK application, she'd catch the error around the message loop.